**Which value validates a customer-managed key**

Validation of a customer-managed encryption key (CMEK) normally involves a separate value, which is part of the required key configuration in the CMEK integration guide. Organizations on Claude Platform on AWS are the exception, as the Anthropic Terraform provider's documentation explains: no such separate value exists there, and an organization's own key is checked at attachment against the Workspace's own compartment identifier. If the key policy uses the compartment condition, the identifier has to be in the policy first, before the key is attached. It is readable as `compartment_id` on the `anthropic_workspace` data source.